Placement rules for thinking blocks, the blocks that hold Claude's reasoning, forbid three things in a Claude API request. A thinking block may not appear in a `user` message, may not have `cache_control` on it, and may not be the final item of the request. Each violation produces a 400 error. A block that `max_tokens` cut off is treated differently: the API accepts it when a `user` message follows.